Chainguard's harness for Mythos vulnerability hunting tests a running copy of the customer's application instead of just its static code. Chainguard's Claude Marketplace listing describes the harness as "Built for the bugs that live at runtime." By the company's account, testing the live application surfaces logic flaws, injection, and resource exhaustion that only show up in context.